# Troubleshooting: downloading a Claude data export

After you request a data export in Claude, the file is delivered through a download link sent by email. These are the common problems at that stage.

**No email has arrived.** A small delay is possible while the export is generated. Check that you are looking in the right mailbox, because the link is sent to the address associated with your Claude account.

**The link doesn't let you download.** Sign in first. You must be signed in to your account to download your data through the link.

**The link worked earlier and now fails.** It may work only once, and it expires 24 hours after creation, so the file should be downloaded immediately. Repeat the export process to receive a fresh link.

**The link came because your personal account closed, and it has expired or won't open.** Repeating the export is not possible in this case. Contact Support soon, because the export can't be sent again after the account's data has been deleted. An owner of your organization may need to make the request on your behalf.

**Part of the artifact list seems to be missing after unzipping.** In a large export, the list of artifacts may be divided among several ZIP files, and the parts may overwrite each other. Unzip the files again, putting each one in a separate folder.